"Internal Anthropic use." is the license wording that appears at the end of one README in the anthropics/claude-quickstarts GitHub repository, directly after its troubleshooting entries. That statement belongs to the quickstart in the `autonomous-coding` directory, which pairs an initializer agent with a coding agent to build complete applications over multiple sessions and is titled the Autonomous Coding Agent Demo.